**Q: Which exception does the Claude SDK throw once the refusal middleware has run out of fallback models?**

None. With client-side fallback, the beta SDK middleware that retries a refused Messages request on the models you list, an exhausted list doesn't raise an error. The SDK returns the last refusal as the response. Suppose your request goes to `claude-opus-5-5` and the list holds only `claude-opus-4-8`. If both decline, your code receives the refusal from `claude-opus-4-8` as the response to the call. An error handler won't see this case, so alerting or a "sorry, can't help" message built on exceptions never fires. Inspect the response that comes back and check its stop reason to learn whether any model actually answered.